`ga4-attribution-comparison` is one of the skills in Google Analytics Skills – Automations.app, a Claude marketplace plugin for Google Analytics 4 (GA4). The skill explains how four views differ from one another: GA4 event attribution, session acquisition, first-touch acquisition and Ads reporting. Its intended use is reconciling credit across those views. It is not meant for equating platform conversions.